A request-normalizing adapter for a coding agent gathers every system message and merges it into the top-level `system` field. Partway through a session with Claude Opus 5.6, the agent adds this entry to `messages`:

```json
{
  "role": "system",
  "content": "Plan mode is off. You can edit files."
}
```

After the adapter hoists it, the request can fail with a 400 error.

Claude Opus 5.6 has preserved thinking, and the Claude API's prefix check fails when the system prompt, tools, or earlier messages change ahead of existing thinking. The agent used a `role: "system"` message, available on models and platforms that accept mid-conversation system messages, so that the top-level prompt could stay constant. Moving the message into `system` makes the thinking already in the conversation invalid.

A library, proxy, or gateway should leave each `role: "system"` message where the caller placed it.